Oskar, a technical writer, has Claude Code drafting a changelog in a terminal on his office desktop. He wants to follow the draft from the bus, so he runs `/remote-control`. Tidying up, he quits the terminal app, leaves the computer switched on, and heads out. On the bus, he opens the Claude app and finds the session offline.

Remote Control lets a phone or browser steer a session that still runs on the local machine. It depends on two conditions together: the computer stays on, and the `claude` process keeps running. Closing the terminal or stopping that process takes the session offline even though the computer has power.

Next time, Oskar should leave the terminal open. He can also confirm the setup before walking out by opening the session in the Code tab of the Claude app.